**Seeing which settings files load before trusting a folder**

Before accepting a folder in Claude Code, a user may want to know which project settings files will be loaded and which of them run commands. Release 2.1.326 of November 16, 2026 put that information on screen. The file names were listed at startup and when using `/cd`, while the marking of command-running files was added for startup. These details were shown in the folder trust prompt.